**`alwaysStartWithDefaultModel` unset: the model for a new project chat**

When `alwaysStartWithDefaultModel` is unset, Claude Desktop on third-party (3P) 19.28495.1 or later chooses the model for a new project chat from what the user saved for new projects in **Settings**. If that model is on the model list, the chat starts on it. If the user saved none, the chat starts on the default model. If the saved model has left the list, the chat also starts on the default model, except that version 20.10192.0 or later starts it on the model that replaces the saved one, where there is such a model.